To let a Claude Managed Agents (beta) agent spread a large stack of reports across many agents in a background workflow run, a TypeScript developer supplies two things: a system prompt saying when to start a run, and dynamic workflows enabled. The example keeps the toolset's web tools off and is not for Amazon Bedrock. Everything goes to `client.beta.agents.create`:

```typescript
const agent = await client.beta.agents.create({
  name: "Report Checker",
  model: "claude-opus-5-6",
  system: "You check reports. When you're asked to check more than a few reports, start a workflow run that reads them in parallel and combines the findings. Check one or two reports yourself, without a run.",
  tools: [{
    type: "agent_toolset_20260401",
    default_config: { permission_policy: { type: "auto" } },
    configs: [{ name: "web_fetch", enabled: false }, { name: "web_search", enabled: false }],
  }],
  multiagent: { type: "multiagent_20261001", workflows: { type: "enabled" } },
});
```